**I'm new to TypeScript and trying to follow the React captions example in the Zoom plugin's video-sdk skill. What shape does a single caption line have?**

Each caption in the Zoom plugin's React `LiveTranscription` component, written for the Zoom Video SDK for Web, is described by an interface named `TranscriptionEntry` with five fields:

```typescript
interface TranscriptionEntry {
  displayName: string;
  text: string;
  timestamp: number;
  isFinal: boolean;
  source: string;
}
```

`displayName` is the speaker's name and `text` is the transcribed words. `timestamp` is a number, `isFinal` marks a finished caption as opposed to an interim one that is still updating, and `source` carries the value from the `caption-message` event, which is `'caption'` or `'translation'`.